**Adding repos one by one to a Claude Tag Bundle. Is there a cap?**

There are limits, and the Claude Tag API (beta, for Claude Enterprise organizations) reports a breach as `repository_limit_exceeded` with status `400`. Two situations trigger it. In the first, a list that gains an entry in your update ends up above 1000 entries. In the second, the Bundle would hold access in more GitHub accounts than a Bundle can, or to more repositories within one account than a Bundle can.

Send a list that fits within the limits. If the Bundle should have write access across an entire GitHub organization, a single `owner/*` entry in `repositories`, the write access list, grants the whole organization.